**Has Humach already shipped AI-powered testing of its own systems in mAI Pilot?**

The Claude customer case study on Humach doesn't present it as shipped. At the time of the study, the customer experience provider was exploring AI-powered testing and evaluation of its own systems, along with deeper sentiment analysis and sophisticated content generation. Humach said it plans to expand its use of Claude and other AI technologies to enhance mAI Pilot, its customer experience platform, and these three were described as advanced features under exploration.